**Teacher documents and student pages compared**

A lesson package from the `k12-lesson-plan-creation` skill (anthropics/k12-teacher-skills) contains teacher-facing documents, namely the lesson plan and observation template, and, when students hold a printed page, student materials. The skill's output contract asks different things of each.

| Topic | Teacher-facing documents | Student pages |
|---|---|---|
| Displayed media | A video, photo or projected image is named in Materials and in the phase script that uses it | Only what is printed on the page appears |
| Wording | Framework names are written out, as in *Science and Engineering Practice* rather than bare *SEP* | Directions use words like "the Evidence column," never "the box on the right" |
| Finish | Teacher notes are finished sentences, and a predicted error gives one specific wrong answer a real student would produce | Each write-in space is labeled, and a drawn item such as a number line states its task in words |

The acronym rule exists so that a teacher never has to look one up. The wording rule for directions follows from photocopying: meaning has to live in the words and never in color, position or decoration alone, although color may still be used alongside the words.

Some requirements cover the whole package. Offers and pointers to the chat conversation appear in no document. Claude is also told to verify every computation by working it through, so that answer keys, worked examples and quantitative chains produce the numbers the materials state. The contract's examples of such chains are an energy pyramid's levels, a ratio table's entries and a coin total.